**Q: I'd like Claude Code to run inside my editor. I use VS Code at home and a JetBrains IDE at work. Which Claude Code plugin do I install for that?**

None, because editor integration is a separate thing. For VS Code, you want the VS Code extension. For a JetBrains IDE, you want the JetBrains plugin. The JetBrains one has "plugin" in its name, which causes the mix-up, but neither of the two is a Claude Code plugin. A Claude Code plugin is a directory of skills, agents, hooks, MCP servers, or other components that Claude Code itself installs and loads as one unit, for example through the `/plugin` command. It adds capabilities to Claude Code, while the extension and the JetBrains plugin put Claude Code inside your IDE.